**Q: What caveats should go into a competitive brief so nobody misreads the price comparison, or relies on it months later?**

The competitive-brief skill in Anthropic's product-management plugin gives a warning on each point. First, pricing is hard to compare fairly, so the brief should note the caveats: different packaging, usage-based vs seat-based models, and enterprise custom pricing. Two listed prices may not be comparable when one vendor charges per seat and another charges by usage. Second, competitive analysis has a shelf life. The skill says to note the date on the brief and to flag the areas that change quickly.